Priya has been named to start an AI initiative at a pharmaceutical company. No executive has yet committed to backing it, several senior scientists are openly doubtful, and the quality group wants to approve rules before anyone touches a tool.

These early problems are the subject of "Lay the foundation," the first part of Anthropic's The Enterprise AI Transformation Guide for Life Sciences. Its stated aim is to "build the architecture that makes AI deployments stick." It explains how to secure executive sponsorship, how to build cross-functional coalitions, and how to address scientific skepticism directly. For the quality group's request, this part includes governance frameworks that compliance and quality teams can sign off on before the first user logs in.